**Q: I want to move one Zoom Rooms location under a different parent location. That's `changeZRLocation`, isn't it?**

No, that operation moves a room. `changeZRLocation` is `PUT /rooms/{roomId}/location`, which changes a Zoom Room's location. To change the parent location assigned to a location, the Zoom Rooms API offers `changeParentLocation`:

```http
PUT https://api.zoom.us/v2/rooms/locations/{locationId}/location
```

Both calls use `PUT` and both paths end in `/location`, so the identifier in the path tells them apart: `{roomId}` for a room and `{locationId}` for a location. The Zoom plugin's `rooms.md` inventory, in the anthropics/knowledge-work-plugins repository, summarizes `changeParentLocation` as "Change the assigned parent location".